# Worked Example: Shortening an MCP Deprecation Window for a Security Risk

This hypothetical case applies SEP-2596 (created 2026-04-17), the Model Context Protocol (MCP) policy for retiring specification features. Feature X has a deprecation SEP, the reviewed proposal that scheduled its retirement. That SEP is Final, sets a twelve-month window and names Feature Y as the migration target. Thirty days after X becomes Deprecated, a security advisory about X is published, and X cannot be mitigated in place.

**Step 1: Test eligibility.** Expedited removal, the shortening of the twelve-month floor, requires an active security risk. A vulnerability qualifies if it has a published advisory or documented in-the-wild exploitation and no in-place mitigation exists. X qualifies. Had a fix in place been available, it would not.

**Step 2: Pick the record.** The risk appeared after the deprecation SEP was Final, so the approval belongs in a short expedited-removal SEP that references the original. A risk known earlier would have been handled inside the deprecation SEP.

**Step 3: Obtain approval.** The Core Maintainers approve under the governance decision process, as they do for deprecation, extension and restoration SEPs. Lead Maintainers can veto the approval.

**Step 4: Respect the floor.** The shortened window MUST leave at least ninety days between X becoming Deprecated and its earliest removal. With thirty days gone, at least sixty remain. A proposal for an earliest removal on day 45 would break the rule.

**Step 5: Decide the removal.** During release preparation the Core Maintainers take the removal decision, which is also subject to Lead Maintainer veto. Before removing X they MUST confirm that Y, the target named in the deprecation SEP, is still Active.